`control`, `action` and `status` together describe the change recorded in an `org_security_control_attestation_updated` activity, the Security posture activity type of the Compliance API Activity Feed. `control` gives the name of a security control, meaning a single recommended setting or practice. `action` reports what happened to the control's attestation, which is a statement about the control that a person recorded. `status` carries the value of that attestation.

```json
{
  "control": "directory_sync_enabled",
  "action": "attested",
  "status": "accepted_risk"
}
```